**Why an authorization server address may not be accepted**

An address longer than 256 characters, or one carrying a query, a fragment, sign-in details, or a port number, falls outside what the Claude Tag console accepts; `:443` is the one port it simply removes. Spaces or special characters in the path are also out, although a plain path such as `/oauth2/token` is fine. These limits govern the token endpoint you enter when connecting an OAuth 2.0 authorization server.